`/theme` is the Claude Code command for choosing a color theme that matches your terminal. A theme picker is also available inside `/config`, so either route lets you make the selection. The choice applies to Claude Code's own theme only. The terminal's color scheme is outside Claude Code's control, because the terminal application sets it.